An engineering firm's internal assistant searches standards documents, drafts contract reviews, and edits code. After the switch to Claude Opus 5.6, search costs rose, one review felt thin, and developers saw tool calls before any stated plan.

Each symptom reflects Claude Opus 5.6's working style, and prompts can adjust it. With search or document tools, it might read more than Claude Opus 5.5, sometimes more than needed; if costs climb, prompt it to keep research focused. It writes more concisely, in rare cases too tersely for detailed work such as legal review, so ask for full detail there. In agentic coding it might call tools before saying what it plans; ask for progress updates if users need the plan first. Introduce these prompts in new conversations, which avoids editing earlier turns, something that can return a 400 error on Claude Opus 5.6.